**Q: I listed just one tool in `allowedTools`, assuming it's a whitelist that hides everything else from Claude. Is that how the Agent SDK treats it?**

No. In the Claude Agent SDK, `allowedTools` (`allowed_tools` in Python) is a permission setting. It affects whether Claude Code approves a call when Claude makes it, not whether the tool appears in Claude's context. Listed tools are pre-approved, apart from the calls that no allow rule approves. Calls to tools you leave out of the list go through the permission flow.

For example, `allowedTools: ["mcp__weather__get_temperature"]` pre-approves the `get_temperature` tool on a server keyed `weather`, and other tools stay in context. To take a built-in away from Claude, omit it from the `tools` option or list its bare name in `disallowedTools`.